Whether a deal adds to or subtracts from earnings per share is expressed as an accretion/(dilution) percentage against the standalone figure. Getting there means combining the net income of acquirer and target, then adjusting after tax for synergies, interest foregone on cash, interest on new debt and amortization of intangibles. The result is pro forma net income, shown with pro forma shares and pro forma EPS. Step 4 of the merger-model skill in Anthropic's anthropics/financial-services repository runs this calculation separately for Year 1, Year 2 and Year 3.